The candidate said yes on the phone this morning, and Tom, who runs a small robotics company, needs something in writing to send her. He knows the job title, the seniority, the city and the pay, but he has never composed such a letter. Anthropic's HR Plugin, designed primarily for Cowork and also usable in Claude Code, has a slash command for this:

```
/draft-offer
```

The `/draft-offer` command drafts an offer letter with compensation details, a start date and terms. Tom tells Claude four things: the role, the level, the location and the comp details. He gets back a complete offer letter draft containing the terms, an equity breakdown and a benefits summary. No integration is required, because he can provide the details manually; a connected HRIS or ATS would add auto-fill.